**`ccpool_` as an `environment_id` value: when the write is allowed**

A `ccpool_` ID names a self-hosted runner pool, and `environment_id` accepts one to set where Claude Tag sessions run. The Claude Tag API lets a Slack channel or workspace be put on a pool that every member may use. It returns `400` when the destination is a restricted pool, one that only some members may use. It also returns `400` when the level currently sits on a restricted pool and the request would change its environment. The API is in beta for Claude Enterprise organizations only.